**Briefing: who the Intercom connector is meant for**

*Subject.* The Intercom connector is listed in the Claude marketplace on claude.com, where an "Add to Claude" option accompanies it. Its stated purpose is to provide access to Intercom data for better customer insights. The listing describes the connector under the name Intercom MCP Server.

*Intended audience.* The listing does not present the server as something for the support team alone. It says that the server lets "teams across your business, not just support" use customer data in their workflows. The outcome that it claims is stated this way: "Every team can act with clearer visibility into what customers need."

*Named uses.* Four activities illustrate the range of work that the listing has in mind:

- Spotting bugs
- Shaping the product roadmap
- Refining messaging
- Preparing for QBRs (quarterly business reviews)

These are phrased as a span, running "from spotting bugs and shaping the product roadmap to refining messaging and preparing for QBRs." The first two concern the product itself, the third concerns how a business words what it says, and the fourth concerns getting ready for a recurring review.

*Whose claims these are.* The statements about cross-team use and clearer visibility come from the Intercom listing in the Claude marketplace, and they describe what that listing says the server makes possible.